Sofia maintains a payments SDK and asks Claude to search online for a dependency's latest changelog. In her team's cloud sessions, Claude has no way to do the search, and she suspects a misconfigured runner.

The runner is working as configured. Her team uses a Claude Code self-hosted environment, a public beta on Team and Enterprise plans in which a runner process on the company's infrastructure executes sessions. Its environment contains:

```bash
export CLAUDE_CODE_USE_BEDROCK=1
export AWS_REGION=us-east-1
```

Web search isn't available in self-hosted sessions that send model requests to Amazon Bedrock. It is one of the differences from sessions on the Anthropic API, and other CLI capabilities also vary by provider. For her task, Sofia can put the changelog in the repository or have it placed on the runner, which is where input files belong for these sessions.